Noor set up Claude Code's vim editor mode so that typing `jj` leaves INSERT mode, using the `vimInsertModeRemaps` setting:

```json
{
  "editorMode": "vim",
  "vimInsertModeRemaps": { "jj": "<Esc>" }
}
```

Now she's writing about a travel app and needs the word "hajj", but the prompt drops into NORMAL mode each time and both letters vanish.

Timing decides what happens. Claude Code inserts the first character of the sequence normally. If the second arrives within one second, the pending character is removed and the editor switches to NORMAL mode, leaving neither character in the input. Once the one-second window has passed, or when a different key follows, the characters remain as literal text. Noor can keep her mapping and type the word by pausing for more than a second between the two `j` presses.